**Last month I read through the guide for moving our prototype to Claude Fable 5.2. Now the lead wants Claude Mythos 5.2 instead. Which doc do I switch to?**

Stay with the one you already have. Its full title is the "Claude Fable 5.2 and Claude Mythos 5.2 migration guide", and it serves developers migrating to either model. The Claude Platform "Migration guides" page lists no standalone Mythos guide, so there is nothing else to look for there. Since your first pass was made with Claude Fable 5.2 in mind, go through the combined guide again with Claude Mythos 5.2 as the target before you update your prototype.